Security researchers who identify and report potential vulnerabilities in good faith have Anthropic's stated appreciation, and Anthropic describes the security of its systems and of user data as its top priority. The company puts its thanks this way: "We appreciate the work of security researchers acting in good faith in identifying and reporting potential vulnerabilities." These claims are Anthropic's own, made in SECURITY.md, the security policy of the anthropics/claude-code repository for Claude Code.